**Questions and answers about the Revnu connector for Claude**

*Where is it listed, and how does it describe itself?*
Revnu appears in the Claude marketplace at claude.com/marketplace/plugins/revnu. The listing's tagline reads: "Your AI growth agent for GTM: marketing, sales, SEO, AI search, content, ads and launches." GTM means go-to-market, and the connector lets Claude hand that kind of work to Revnu.

*How many tools does it list?*
There are 24. Seven of them relate to the Revnu agent and the user's account: `ask_revnu`, `agent_status`, `agent_thread`, `agent_message_status`, `whoami`, `results_get` and `customer_sync`.

*Which tools concern leads?*
Four tools do: `leads_list`, `lead_get`, `lead_update` and `lead_note_add`. Browsing leads, pipeline and results is among the things Claude can do when it reads a user's Revnu account.

*Is there a blocklist?*
Three blocklist tools are listed, named `blocklist_list`, `blocklist_add` and `blocklist_remove`.

*What can Claude do with workflows?*
Claude can list, pause or delete workflows that already exist. The two tools with the workflow prefix are `workflow_pause` and `workflow_delete`.

*What happens before something goes out?*
Any item to be published, posted, launched or sent is placed in the user's review queue. Approval belongs to the user, who gives it item by item in the Revnu app inside Claude, and Claude can see what is waiting in that queue.